**Q: Zoom Video SDK, Windows, C++. I can call joinSession first and attach my listener on the next line, right?**

No. The Zoom plugin's Windows session join example (in anthropics/knowledge-work-plugins) marks that order as wrong: a listener added after `joinSession` arrives too late, and callbacks will be missed. The delegate, meaning your class that implements `IZoomVideoSDKDelegate` and receives session events, has to be registered before the join call. Here `g_sdk` is the `IZoomVideoSDK*` object, `MyDelegate` is the delegate class, and `context` is the `ZoomVideoSDKSessionContext`:

```cpp
// CORRECT
g_sdk->addListener(new MyDelegate());
g_sdk->joinSession(context);

// WRONG - callbacks will be missed
g_sdk->joinSession(context);
g_sdk->addListener(new MyDelegate());  // Too late!
```